**How do I mark an MCP request to run as a task, and who creates the ID?**

*I expected the server to hand me a job ID after I call a long tool. How does SEP-1686 do it?*

In SEP-1686 (MCP Tasks proposal, created 2025-10-20), the client generates the ID. You augment a request with task execution by putting the `modelcontextprotocol.io/task` key in its `_meta`:

```json
{
  "modelcontextprotocol.io/task": {
    "taskId": "786512e2-9e0d-44bd-8f29-789f320fe840",
    "keepAlive": 60000
  }
}
```

`taskId` is a required string, a client-generated unique identifier. `keepAlive` is an optional number: the requested milliseconds to retain results after completion, which the receiver may override. A receiver without task support for that request processes it normally and ignores this metadata. SEP-1686 is a historical record of the experimental tasks feature in the `2025-11-25` Model Context Protocol specification and omits later changes.